After a Model Context Protocol (MCP) server sends `roots/list`, the answer comes from the client as an object with one field, `roots`. That array can hold several `Root` entries, for example `file:///home/user/repos/frontend` named "Frontend Repository" and `file:///home/user/repos/backend` named "Backend Repository". The schema calls this answer `ListRootsResult` and marks it deprecated as of protocol version 2026-07-28.

```typescript
interface ListRootsResult {
  roots: Root[];
}
```